**Unrecognized `type` values in `purview_sensitivity_labels`**

The `type` inside `purview_sensitivity_labels` says what kind of answer the Claude Compliance API has about the Microsoft Purview sensitivity labels a file had when uploaded. The field is part of the Get file metadata response from `GET /v1/compliance/apps/chats/files/{claude_file_id}`. A caller that receives a `type` it does not recognize should treat it as an answer that is not known, and should not conclude that the file was labeled or unlabeled.